**Choosing where a value goes in a Claude Code hook's JSON**

What a Claude Code hook wants to do determines which part of its JSON object it fills in. To set something that any event accepts, like whether Claude keeps going, it uses a universal field such as `continue`. To block or give feedback on the events that support it, it sets `decision` and `reason` at the top level. Richer, event-specific control belongs in a nested object that must name its event in `hookEventName`; that object is `hookSpecificOutput`.